**Q: My understanding is that on the Claude API, if I edit a tool's schema halfway through a conversation, I have no way to avoid losing my prompt cache. Still true?**

No. Since a beta that Anthropic announced on September 22, 2026, the Claude API lets you place a tool's full definition in a system message partway through the conversation. Three kinds of change are possible this way without invalidating the prompt cache: adding a tool, changing a tool's schema, and moving a server tool to a newer version. Your schema edit is the second case. The definition goes in a `tool_addition` block inside the mid-conversation system message, and the beta requires the `inline-tools-2026-09-15` header.